**Onboarding memo: how our GitHub agent reaches its MCP server**

Welcome to the team. Our Claude Managed Agents integration (beta, PHP SDK 1.0.0+) has three places that must agree with one another, and you will touch all of them.

First comes the declaration. We create the agent once with `$client->beta->agents->create(name: 'GitHub Assistant', model: 'claude-opus-5-6', mcpServers: [...], tools: [...])`. Inside `mcpServers:` sits this entry, built with a class from `Anthropic\Beta\Agents`:

```php
BetaManagedAgentsURLMCPServerParams::with(
    name: 'github',
    url: 'https://api.githubcopilot.com/mcp/',
)
```

Please do not look for a place to paste a token there. Auth goes in a vault, which is a separate store for credentials.

Second is the toolset. The `tools:` array of the same call contains the entry below, and its `mcpServerName` repeats the `name` from the declaration. If you ever rename the server, update both strings together.

```php
BetaManagedAgentsMCPToolsetParams::with(mcpServerName: 'github')
```

That array is not limited to MCP. Ours also holds `BetaManagedAgentsAgentToolset20260401Params::with(...)`, so the agent toolset and the GitHub toolset live on one agent.

Third is the session, which our application creates for each job using the stored agent:

```php
$session = $client->beta->sessions->create(
    agent: BetaManagedAgentsAgentParams::with(
        id: $agent->id,
        version: $agent->version,
    ),
    environmentID: $environment->id,
    asyncTools: ['type' => 'enabled'],
    vaultIDs: [$vault->id],
);
```

We pass a single vault today. The brackets are still required, since `vaultIDs` is an array that can name more than one. On SDK versions before 1.0.0, most of these `::with()` calls would also need a `type:` argument.